**After a file is deleted, can the Compliance API still give me anything about it?**

*I was hoping there's a way to pull the contents back, or failing that, some trace that it existed.*

The contents can't be retrieved. Once a file has been deleted, its content is gone, and reading it through the Compliance API returns a 404 `not_found_error`.

The trace does survive. The file's activity records stay in the Activity Feed, which you query with `GET /v1/compliance/activities`, for the 6-year retention window. For a `claude_file_...` ID, look for activities such as `claude_file_uploaded` and `claude_file_deleted`. If the file was removed along with its chat, no `claude_file_deleted` record exists, so check for the chat's `claude_chat_deleted` activity instead.